**Q: I'm drafting a trial protocol with Anthropic's clinical-trial-protocol skill. How does it suggest checking that participants actually use the treatment?**

Step 3 of the clinical-trial-protocol skill in Anthropic's GitHub repository anthropics/healthcare (file `references/03-protocol-intervention.md`) tells Claude to cover this in protocol Section 6.5, Study Intervention Compliance, with a target of 30 lines. The monitoring methods depend on the intervention:

- Oral medications: pill counts of returned pills, a participant diary kept as a daily log, and pharmacy dispensing records.
- IV or injectable products: direct observation when administered in clinic, and infusion logs.
- Devices: device interrogation (if applicable), a device diary and follow-up assessments.

The skill also lists pharmacy records review and tracking through an IWRS (Interactive Web Response System).